# Annotated files: following references from a deployment

Three small files show how `ant apply` (Anthropic's `ant` CLI, 2.18.0 or later) links Claude Managed Agents resources. Only the reference fields appear in these excerpts.

```markdown
---
# deployments/nightly.md
agent: ../agents/summarizer.md
environment_id: ../environments/cloud.yaml
vault_ids: [vlt_...]
---
```

The agent and environment are paths, relative to the file that names them. `vault_ids` is different: it takes `vlt_...` IDs and not paths.

```markdown
---
# agents/summarizer.md
skills: [../skills/pr-summary]
---
```

A skill is attached by the path to its directory, again relative to the naming file. IDs such as `agent_01...` or `env_01...` are for resources that the repo's files don't manage, and anything else is sent as written.

```yaml
# vaults/team.yaml
display_name: Team
```

Because the deployment needs the vault's ID, the vault is applied first and the ID is copied from `claude-lock.json`, where `ant apply` records IDs under each file's path as the plan prints it:

```sh
ant apply vaults/team.yaml
jq -r '.resources["./vaults/team.yaml"].id' claude-lock.json
ant apply --dry-run -v deployments/nightly.md
```

The last command names one file, yet the plan includes the agent, the environment and the skill, since referenced files are applied too, in dependency order and with IDs filled in. It also covers whatever the lock file already tracks, so read it for changes to resources you did not name.

The same pieces can share one directory per agent: `agents/summarizer/agent.md` beside `environment.yaml`, `vault.yaml` (carrying `type: vault`) and `deployment-nightly.yaml`. Files named only for their kind then take the directory's name, and since paths are relative, the skill reference becomes `../../skills/pr-summary`.